Letting AI fully run core operations like accounting and payroll, and the guardrails that make this possible, formed one subject of a talk about freee at Code with Claude. Another subject was a shift among freee's customers, who are becoming builders. The person who walked through these two points was freee's Co-Founder and CAIO, Ryu Yokoji, in his session on rebuilding the company's product for AI to use.